A supervising analyst gets back a draft that measures the company against only three rivals, with no word on why those three. Under the initiating-coverage skill's Task 3 valuation workflow, part of Anthropic's financial-services repository, that draft falls short twice. The workflow tells Claude to identify 5-10 peer companies for the comparable companies analysis, and it says: "Document rationale for each peer selected."

Its template shows the mix a list can have. The first two slots are direct competitors, the third is an adjacent player, the fourth has a similar business model and the fifth is a regional competitor, followed by a prompt to add 3-5 more. To meet the workflow, the draft needs at least two more peers and a written reason for every name. The workflow's own illustrative table uses seven peers.